**Three 400 errors with a direct fix**

Status 400 in Claude Enterprise MCP tunnel setup has three variants with direct fixes:

- With `maximum of 2 non-archived certificates`, make room for the new certificate authority (CA).
- For an archived tunnel, set up a new tunnel, since archiving is permanent.
- For a disabled or revoked customer-managed encryption key, have the key turned on again.

The text logged with the status tells you which variant you have.